**Zeros in both cache counts during a quick test**

Ravi tests his new trivia bot on Claude Opus 5.5 with a one-line system prompt and messages such as "Hi". He has passed `cache_control={"type": "ephemeral"}` to `messages.create()` in the Python SDK, yet the response's `usage` field shows 0 for both `cache_read_input_tokens` and `cache_creation_input_tokens`. He suspects a bug in his code.

The request is simply too short. Prompt caching on the Messages API doesn't cache short requests, and on Claude Opus 5.5 a request needs at least 512 tokens, counting the system prompt. Until the conversation reaches that length, both cache counts stay at 0.

Ravi can keep `cache_control` in every request and continue the conversation, or test with longer text. Once the length is reached, a `cache_read_input_tokens` value above 0 on a later turn confirms a read from the cache.